The technical founder of a small startup must pick one language model to sit underneath a programming product, and he wants to hear how another founder made that call. Bito faced the same decision for its developer agents. It evaluated various AI models and selected Claude. In Anthropic's case study on Bito, CEO Amar Goel gave his reasons: "We chose Claude for its superior understanding of complex technical queries and safe handling of sensitive data. Its ability to understand and generate executable code set it apart from other LLMs." LLMs are large language models. From Goel's account, the founder gets three criteria that one company applied: grasp of hard technical questions, treatment of sensitive data, and skill with code that can be run. The comparison with other models is Goel's own judgment.